**Avoiding a silent start on default settings**

No warning appears when a self-hosted Claude Managed Agents server starts without your settings file; it just uses defaults. In a Docker Compose upgrade, guard against this whenever the name-recording script `keep-names.sh` failed or was skipped on the first attempt. Besides rerunning the script, go to the old Compose directory and run `cp compose.config.yaml "<new-directory>/"`, substituting the new Compose directory's full path for the placeholder.